Besides the create, list, update and delete requests, Claude Platform has a test request for the destinations used in OpenTelemetry API tracing, and these requests cover the destinations' workspaces too. Responses carry fields such as `delivery_health` and `state`. This set of five request types makes up the beta API for telemetry destinations.